`managedSourcesBehavior` and `parentSettingsBehavior` are enterprise keys in Claude Code that work only in managed settings, the settings an organization deploys. `managedSourcesBehavior` composes every managed source you deploy instead of using the highest-priority one alone. `parentSettingsBehavior` determines whether restrictions passed by an SDK or IDE host are applied or dropped when you deploy managed settings.